A head of support at a hotel group has ten minutes to decide whether a change to the assistant stays, and she asks what the report should contain. After a fold, where a subagent becomes a skill and tools in the main agent, Anthropic's single-agent-loop-kit checks in using the `SKILL.md` layout of Found, Recommend and Need. Found holds the comparison table, the with-and-without-skill result, every task that changed with its cause from the trace, any task whose route changed, edits to the main agent's prompt, and anything skipped. Recommend gives keep, fix or revert, or more reps when the result is unclear, with the reason. It also names the next worklist item with its token estimate from the baseline, produced by `estimate.py` and shown next to what this run used. Need is a single question that she answers.